**Which PHP platform client lets you choose the static constructor?**

Three platform clients in the Anthropic PHP SDK are built by a static call, and one of them offers a choice. Google managed Claude models on Google Cloud start from `::fromEnvironment()`, and Microsoft Foundry starts from `::withCredentials()`; those classes are `Anthropic\Vertex\Client` and `Anthropic\Foundry\Client`, in that order. The client that supports both methods serves Amazon Bedrock's `bedrock-runtime`, and its name is `Anthropic\Bedrock\Client`.

```php
$vertex  = Anthropic\Vertex\Client::fromEnvironment();
$bedrock = Anthropic\Bedrock\Client::fromEnvironment(); // or ::withCredentials()
```